# A conversation about an inherited Claude API key

*Priya has taken over a shared internal bot that calls the Claude API from a server with no identity provider. Marcus is an organization admin.*

**Priya:** The engineer who configured this bot left months ago, yet its key still works. How?

**Marcus:** It's a workspace key, the legacy type. It acts as no one, so it keeps running after whoever set it up is gone. We gain security and observability by replacing it.

**Priya:** What does that involve?

**Marcus:** For a move to a personal or service account key, four steps. You decide the key type, create the new key, deploy it, and then retire the old key.

**Priya:** I could make a personal key right now.

**Marcus:** A personal key acts as you and stops working if you leave the organization. It fits a tool that only you run. The bot is shared and unattended, so a service account key is the match.

**Priya:** We don't have a service account for it. Can I add one?

**Marcus:** That job goes to an organization admin. I'll create it on the Service accounts page in the Claude Console, at `platform.claude.com/keys/service-accounts`, and I'll add it to the workspace too. The service account key is also something you ask an organization admin to create, so I'll handle that.

**Priya:** Should it cover the whole organization?

**Marcus:** Does the bot use more than one workspace?

**Priya:** Only one.

**Marcus:** Then I'll scope it to the workspace that the old key belongs to. Organization scope is for an integration that needs several.